**How to find, read and answer a review case with the beta Compliance API**

These steps use the Review endpoints of the Claude platform's beta Compliance API.

1. List the cases.

```
GET /v1/compliance/review/cases
```

This is List Review Cases. The result spans every organization within reach of the API key, with the most recent cases at the top by default. Expect closed cases alongside open ones, because both kinds are included unless `status` is set.

2. Read the case of interest.

```
GET /v1/compliance/review/cases/{case_id}
```

Get Review Case reads one review case, identified by `case_id` in the path.

3. Read a flagged message when its content is needed.

```
GET /v1/compliance/review/items/{item_id}
```

Get Review Item returns a message that Anthropic flagged for the organization to review, and the result includes both the request and the response. One condition affects the call: for a message that was recorded with a user profile, send that profile's ID in the `anthropic-user-profile-id` header.

4. Send the conclusion.

```
POST /v1/compliance/review/cases/{case_id}/respond
```

Respond to Review Case submits the caller's conclusion on the case. Finish all reading before this step, because it can't be undone. Sending a response closes the case, and once a case is closed it can't be reopened.

Of these four calls, only the last uses `POST`. Listing cases, reading a case and getting an item are all `GET` requests.